**Claude Sonnet 5 works for us on Bedrock with the `au` prefix. Will `jp` work the same way?**

It won't. On Amazon Bedrock, Claude Sonnet 5 takes four of the five inference profile prefixes, which set where AWS routes a request: `global`, `us`, `eu` and `au`. It doesn't take `jp`. Three models share this pattern:

- Claude Sonnet 5: `anthropic.claude-sonnet-5`
- Claude Opus 5: `anthropic.claude-opus-5`
- Claude Opus 4.6: `anthropic.claude-opus-4-6-v1`

So `au.anthropic.claude-sonnet-5` is valid, and no `jp` counterpart is listed. If you need `jp`, Claude Sonnet 5.5 takes it, as `jp.anthropic.claude-sonnet-5-5`. Because AWS adds prefixes over a model's life, look at AWS's model card for Claude Sonnet 5 before you rule `jp` out for good.